Last Tuesday Amara made `service` a required argument for incident subscriptions on her MCP server. Everything looked fine at first. Later, customers with long-running callbacks began reporting `InvalidParams` errors, though they had changed nothing.

The delay comes from how webhook delivery works in the MCP Events extension (SEP-3415, created 2026-10-05, for protocol revision `2026-07-28` and later). A client keeps a webhook subscription alive by calling `events/subscribe` again before its TTL expires, and that refresh re-sends the subscription's `arguments`. If the event type's `inputSchema` now rejects them, the refresh fails with `InvalidParams`.

For this reason an `inputSchema` SHOULD NOT be tightened so that previously accepted `arguments` become invalid. Amara should make `service` optional again, and publish the stricter schema under a new event name if she still needs it.